Where plan limits do not apply (Vertex, Bedrock, Foundry, API key), a session's cost and token usage can be read in the Account & usage dialog and the session manager. Stopping a background shell or another running task is done from the agent map, which `/tasks` opens. Copying a reply uses the Copy response button or `/copy`, signing out uses the Sign out row or `/logout`, and "Unarchive all" sits on Archived sessions. These were all added to Claude Code's VS Code extension in release 2.1.277.